**One Claude API response that used server tools had thinking blocks scattered among the calls, not just at the top. Why?**

You're seeing interleaved thinking, which changes where thinking blocks are placed. It applies to server tools as well as client tools. With server tools, a single response can hold thinking blocks between its calls, so a parser that looks only at the start of the content will miss some of them.

Interleaving affects the position of the blocks, not Claude's ability to run tools in sequence. Claude can chain tool calls whether or not interleaved thinking is in play, so a chain of calls with no thinking blocks in between is also a valid response.